A support engineering group already reaches its ticketing system from Claude Code through an MCP server. The lead, Arjun, also emails teammates a triage skill to copy onto their machines, and he would prefer it arrive with the server.

Skills over MCP covers this. An MCP server can provide skills to Claude Code alongside its tools, provided the server implements the Skills extension to MCP. It works for three kinds of server: claude.ai connectors, servers you add yourself, and servers that come from plugins. Teammates then use a skill by asking Claude or typing its name as a command.

Arjun should check versions first. MCP skills require Claude Code v2.1.331 or later, and skills from claude.ai connectors require v2.1.347 or later. Teammates in the Desktop app should check the Code tab's Claude Code version.